**Controlling whether Claude waits for a subagent (Claude Agent SDK)**

When you want Claude to hold off until a subagent finishes, say so in your prompt, for instance "run the test-runner agent and wait for it". When you want a particular agent to stay in the background as a non-blocking task, change its definition instead: give its `AgentDefinition` the field `background` with the value `true` (`True` in Python).

```python
from claude_agent_sdk import AgentDefinition

coverage = AgentDefinition(
    description="Analyzes test coverage.",
    prompt="You report on test coverage.",
    background=True,
)
```